An Anthropic SDK client accepts Workload Identity Federation credentials in either of two forms. You can hand them to the constructor explicitly, or you can pass nothing and let the SDK look for credentials in environment variables or the active profile. The lookup follows the credential precedence order: constructor arguments, then `ANTHROPIC_API_KEY` / `ANTHROPIC_AUTH_TOKEN`, then an explicit `ANTHROPIC_PROFILE`, then the federation environment variables, then the implicit active profile. Whichever tier first yields a credential is used for calls to the Claude API.